**Design note: choices behind a minimal RAG pipeline**

The Claude Academy course "Claude with Google Cloud's Vertex AI" implements retrieval-augmented generation (RAG), the technique of finding relevant document passages to use in a response, in Python. Its pipeline runs through five steps. The first three work on the document: chunking the text by section, embedding each chunk, and storing the embeddings in a vector database. The last two handle a question: embedding the user's query and searching the database for the most relevant chunks. An embedding here is a numerical vector that stands for the meaning of a text. Three design choices shape the implementation.

*Chunks follow the document's sections.* The example report, report.md, is cut into logical sections by a course helper function, and each section can then be processed individually.

```python
chunks = chunk_by_section(text)
```

*One function embeds both sides.* Stored chunks and the user's query have to share an embedding space, so `generate_embedding` serves for both:

```python
embeddings = generate_embedding(chunks)
user_embedding = generate_embedding("What did the software engineering dept do last year?")
```

*Content is stored with the vector.* A RAG system can record just an ID next to each embedding and use it to look up the original text, as some implementations do. The course takes the simpler route and places the text directly beside each vector. Each embedding goes into the course's custom `VectorIndex` store with its chunk:

```python
store.add_vector(embedding, {"content": chunk})
```

A search result then carries its text in `doc["content"]`, where `doc` is the matched document.